**Briefing: API credits added to Claude's Max, Ultra, and Team plans**

On October 7, 2026, Anthropic posted an entry in the Claude changelog titled "Monthly API credits now come with Max, Ultra, and Team plans." It announced that these three subscriptions include a monthly amount of credit for the Claude Platform, where subscribers can run apps and agents of their own.

**What the credits are for.** The changelog's summary reads, "Use the credits to run your own apps and agents on the Claude Platform." Since the credit comes with the plan, a Max, Ultra, or Team subscriber can run those apps and agents without adding a payment method.

**How much Max and Ultra receive.** Each of these two plans has a single monthly figure. A Max subscription carries $100 of Claude Platform API credit a month. An Ultra subscription carries $200 a month, twice the Max amount. The Team plan works differently, since its credit is calculated from the seats that it holds.

**Timing.** Anthropic did not describe the change as arriving everywhere at once. According to the October 7 entry, the credits would reach accounts over a few days, so a Max, Ultra, or Team subscriber who looked on the day of the announcement might not yet have seen them.